For the earlier models, as the README of `merchant-agent/core` puts it, the merchant agent in anthropics/commerce-agents carries grounding rules for metrics and for the queue, plus a detector named `change_requested`. Separately, the package includes an extraction prompt and a fence called `merchant_data`, which are found in the pair of modules `fencing.py` and `memory.py`. The grounding rules and the detector are kept in the `merchant_agent` package's `grounding.py`.